**Q: How does the buyer-list skill in Anthropic's Investment Banking plugin score each strategic acquirer?**

A: Each strategic buyer gets a row in an eight-column table. The buyer-list skill in anthropics/financial-services names the columns Buyer, Sector, Revenue, Strategic Fit, Financial Capacity, M&A Track Record, Likelihood and Priority. Three columns come with set values. Strategic Fit is rated High/Med/Low, M&A Track Record is rated Active/Moderate/None, and Priority is rated A/B/C. The template shows no preset values for the other five columns: Buyer, Sector, Revenue, Financial Capacity and Likelihood. Financial sponsors are assessed in a separate table with different columns.